# How to Look Up Scopes for Setting Up a Zoom Webinar

These steps use the Zoom plugin in Anthropic's knowledge-work-plugins GitHub repository to find granular scopes, the OAuth permission strings listed for individual Zoom API endpoints.

1. **Open the reference.** Inside `partner-built/zoom-plugin`, open `skills/oauth/references/granular-scopes.md`, which takes its content from https://developers.zoom.us/docs/integrations/oauth-scopes-granular/. Go to the Zoom Meeting heading and find the Webinars table, where each endpoint sits beside its scopes.

2. **Find the scope for listing webinars.** The List webinars row gives `webinar:read:list_webinars`.

3. **Look up templates.** Listing templates uses `webinar:read:list_templates`, and creating one uses `webinar:write:template`.

4. **Check the registration rows.** Registration questions are read with `webinar:read:list_registration_questions` and changed with `webinar:update:registration_question`. Batch registration uses `webinar:write:batch_registrants`, and a registrant's status is changed with `webinar:update:registrant_status`.

5. **Gather the branding scopes.** Session branding is fetched with `webinar:read:branding`. Wallpaper is uploaded with `webinar:write:branding_wallpaper` and removed with `webinar:delete:branding_wallpaper`. A virtual background is uploaded with `webinar:write:branding_virtual_background` and made the default with `webinar:update:branding_virtual_background`.

6. **Add surveys.** Getting a webinar survey uses `webinar:read:survey`, and deleting one uses `webinar:delete:survey`.

7. **Cover status changes.** The Update webinar status row gives `webinar:update:status`.

8. **Note the variants.** According to the reference, every scope named in steps 2 through 7 is also listed with an `:admin` suffix and a `:master` suffix. The base and `:admin` forms share one table row, and the `:master` form has a second row under the same endpoint name.